**How many items to show side by side in Claude**

Between 3 and 8 items keeps a horizontal row easy to scan, and that range is Anthropic's guideline for an MCP App's inline carousel in Claude conversations. Every card in the row carries an image and a title, with metadata capped at 3 lines. A call to action (CTA) is optional, and a card gets no more than 1. Cards in the same carousel share their dimensions and follow the same visual hierarchy.